**The pattern sweep in math-olympiad**

The pattern sweep is the math-olympiad skill's check of a proof against its 12 verifier patterns, and it covers all 12 at every model tier. What differs is how the patterns are used. For Haiku, the skill's file `model_tier_defaults.md` says the model can follow a checklist and that "the patterns are the scaffold." Sonnet sweeps all 12. Opus also covers all 12 but gives each pattern a dedicated agent of its own. The skill is a competition-math plugin in anthropics/claude-plugins-official.